Claude Opus 4.6 was priced at $5/$25 per million tokens across its full 1M-token context window when that window became generally available, and Claude Sonnet 4.6 was priced at $3/$15 per million tokens. These were the standard prices for each model. Anthropic applied no multiplier for long requests, so the per-token rate for a 900K-token request matched the rate for a 9K-token request.